A data analyst named Tomás built a Claude Code skill, a `SKILL.md` instruction file invoked by typing `/` and its name, that summarizes changes on a Git branch. He wants colleagues to see that the command expects a branch name, but the `<branch>` he wrote in the description shows up as `&lt;branch&gt;`.

Claude Code offers two ways to show the placeholder. The first keeps it in the description and swaps the angle brackets for square ones, which display as typed:

```yaml
description: Summarize changes on [branch]
```

The second moves it to the `argument-hint` frontmatter field, which shows after the command name:

```yaml
description: Summarize changes on a branch
argument-hint: <branch>
```

If Tomás also uploads the skill to claude.ai or the Skills API, he should check whether `argument-hint` is accepted there before choosing the second option.